The first-party Claude API (`api.anthropic.com`) is the only place where an organization can hold an OAuth app for signing in with Claude, a beta feature. This matters to developers whose sole access to Claude is through a cloud platform. They create a separate Claude Console organization on the Claude API, and the OAuth app is created in that new organization.